An admin of a Claude Enterprise organization may want to decide which models members can use in the first place, and not merely which one a conversation begins with. Choosing the starting model is the job of Default model. Restricting the set of models on offer, for everyone or for one custom role, is the job of the setting called Model access.